**Q: Code Review keeps leaving piles of tiny comments on our pull requests, including on generated files. Can we change what it flags?**

Yes. You customize Code Review in Claude Code by committing instructions to the repository it reviews. There are two places for them. `CLAUDE.md` carries project instructions that Claude Code reads for every task, reviews included, and Code Review also reads `AGENTS.md` files. `REVIEW.md` carries instructions for reviews alone.

Committed instructions are how a team cuts the volume of nits, stops comments on generated files, or adds a rule it cares about. Both of your complaints concern review behavior, so `REVIEW.md` is the right file. Add it at the repository root, merge it, and then protect your default branch.